**Q: I've got Claude digging through a huge pile of documents on a tangled question. How should I prompt it to stay organized?**

Ask for a structured method. Anthropic offers this sample prompt for complex research:

```text
Search for this information in a structured way. As you gather data, develop several
competing hypotheses. Track your confidence levels in your progress notes to improve
calibration. Regularly self-critique your approach and plan. Update a hypothesis tree or
research notes file to persist information and provide transparency. Break down this
complex research task systematically.
```

Rival hypotheses, recorded confidence, recurring self-critique and a maintained notes file help Claude move methodically through a big corpus and question its own findings in repeated passes. The notes file also preserves information and shows you how the work is going.